Carlos automates a booking application. To keep runs from crashing, he nudges off-screen click positions to the nearest edge and passes every wait time through as received, assuming something upstream has validated the values.

Nothing has. For the beta computer toolset (`computer_toolset_20260801`), the Anthropic TypeScript SDK does not check the `input` that reaches a tool, so his `BetaAbstractComputerToolset20260801` subclass does the validation. It should throw `ToolError` when a field is missing or malformed, and when a coordinate falls outside the display. Such a coordinate should not be clamped. It should also throw for a `duration`, `repeat` or `scroll_amount` that the backend should not honor.

```ts
import { ToolError } from '@anthropic-ai/sdk/helpers/beta/toolsets';
```

Throwing does not end the run: the model reads the error's text, unredacted, and the run continues, so Carlos words these errors as fixed phrases.